**Does Claude for legal teams hook into iManage?**

Yes. Anthropic names iManage among the tools that Claude for legal teams connects to, alongside NetDocuments, Ironclad and Bloomberg Law. The list is given as a range of examples of tools that legal teams already use. The stated purpose of these connections is to let a team skip re-explaining, copy-pasting and tab-switching. Anthropic also says that contract systems, document repositories and matter data can be brought into Claude through the open Model Context Protocol (MCP).